**Q: Our Claude Primary Owner account isn't in our IdP directory at all. Will SCIM delete it on the next sync?**

No. A Claude organization's Primary Owner is exempt from SCIM reconciliation, meaning the sync that brings membership in line with your Identity Provider (IdP). If the Primary Owner account is absent from the IdP directory, or isn't a member of any group mapped to a role, the sync skips it and leaves both its membership and its role intact. Be careful not to generalize from this: the exemption covers only the single Primary Owner role. Accounts with the Owner or Admin role get no such protection.